# The two halves of an automated MCP Registry release

Publishing a Model Context Protocol (MCP) server to the MCP Registry can be automated with one GitHub Actions workflow, stored in the server project at `.github/workflows/publish-mcp.yml`. The example workflow has two halves that run in a fixed sequence.

The first half releases the underlying package. The example is written for an npm-based local server, so it checks out the code with `actions/checkout@v5`, sets up Node.js using `actions/setup-node@v5` with `node-version: "lts/*"`, and then runs four commands:

```bash
npm ci
npm run test --if-present
npm run build --if-present
npm publish
```

The `npm publish` step receives its credential as `NODE_AUTH_TOKEN: ${{ secrets.NPM_TOKEN }}`.

The second half begins only when those steps are done. It installs and verifies `mcp-publisher`, the command-line tool for the registry, then authenticates, then publishes the server to the MCP Registry.

This split determines what to change when adapting the example. The npm steps are specific to one package type, whereas the MCP Registry publishing steps are the same for all package types. A server distributed another way replaces the first half and keeps the second.

Automation built on this pattern targets a service that has not reached general availability. During the current preview, the MCP Registry may see breaking changes or data resets, and issues are reported on GitHub at https://github.com/modelcontextprotocol/registry/issues.